Paying for user-approved purchases through a digital wallet is the subject of a Claude changelog entry dated October 21, 2026, and labeled Beta. The wallet in question is Link, which belongs to Stripe, and the product doing the paying is Claude Duet. The entry carries the title "Claude Duet can now pay with Link".